**A team that needs its own mix of models and limits**

The data science group in Lucia's organization needs a different combination of models and spending room than the communications staff. Lucia, the organization's owner, wants to see what standard options exist and, if none of them match, define one for that group.

She should open the **Tiers** page of the Claude for Government organization admin portal. A seat tier decides which models a member can use and how much. The Tiers page lets an owner review the Anthropic-managed seat tiers and create the organization's own tiers with custom model access and spend limits.

Lucia can look over the Anthropic-managed tiers first. If none fits, she creates a tier with the model access and spend limits that the data scientists need, then changes each person's seat tier on the Users page.